Gareth manages developer tooling at a manufacturer that deploys Claude Desktop with its own model provider. While writing an onboarding note, he drafts a line saying that Cowork stops Claude from pushing to GitHub or publishing packages, because that is what he saw on his personal account.

The line would be wrong for his company. When an organization deploys Claude Desktop with its own model provider, the admin's list of allowed hosts replaces Cowork's regular network settings, such as **Which sites to allow** and **Domain allowlist**. In that deployment, Claude Desktop doesn't block uploads to `github.com`, `registry.npmjs.org`, `registry.yarnpkg.com` or `crates.io`, the hosts that are otherwise download-only in a task unless every site is allowed.

Gareth rewrites the note: the allowed-hosts list determines what shell commands can reach, and staff shouldn't expect Claude Desktop to stop a `git push` or a publish command to those hosts.